Sessions, artifacts, and provenance bundles all need storage in order to work, which makes Claude Science stateful and places it outside Zero Data Retention (ZDR). The retention control that Claude Team and Enterprise plans do support is custom data retention. Approved customers can get ZDR on two other Anthropic offerings, Claude Code and the Claude Platform (API).